**Examples and upgrade guides: two kinds of reference in an Anthropic SDK repository**

Besides library code, the GitHub repositories for Anthropic's Claude API SDKs hold reference material that answers two separate questions.

The first question is how a feature is written in a given language. Runnable programs in each repository's `examples/` directory answer it. Coverage is not identical everywhere. Refusal fallback is a case in point: the examples on that topic demonstrate a client-side route, built on middleware registration and fallback state, and a server-side route, built on the `fallbacks` parameter, yet `anthropic-sdk-rust` lacks them. A Rust developer has runnable programs to study, only not on that subject.

The second question is what changes when the SDK package itself crosses a major version. A major-version upgrade guide answers that one. It lives in the SDK's repository and is the authoritative list of changes. The Python SDK's move from 0.x to 1.x has such a guide, and the move needs one, since it involves breaking changes and a new minimum Python version.

Upgrade guidance also exists in a second place. The claude-api skill bundles a file at `{lang}/claude-api/sdk-upgrade.md`, where `{lang}` stands for the SDK language, and this file is the executable form of the guide. Two descriptions of one upgrade can differ, so an order of precedence is fixed: in a conflict between the bundled file and the repository guide, the repository guide is the one to follow.